**`last_checked_at` changed right around when we attached the bucket. I thought only the daily check wrote it?**

*Enterprise Frontier Safeguards, Amazon S3, reading through the Admin API.*

The daily check is just one of three events. For a customer-owned S3 bucket in Enterprise Frontier Safeguards (EFS, in beta), `healthy` (whether the latest check passed) and `last_checked_at` (when it ran) are set:

1. When the bucket is activated.
2. When it passes Anthropic's check before being attached as `safeguards_storage`.
3. On Claude Platform, when the daily check reaches a result.

Your timing fits the second event. The third has two conditions: it applies on Claude Platform, and the check has to reach a result. Otherwise the fields keep their old values, so `healthy` may stay `true` after the bucket breaks.